**Q: What is Binder Gauntlet's interface-confidence screen actually good for when I review a panel?**

The back-tests page recommends using it as a floor-and-ceiling check. A design that scores with the negatives has failed. A design that scores with the binder anchors, natural and engineered PD-1 in the PD-L1 test, "has earned a look by a protein scientist, nothing more." Designs should not be ranked against one another by "strength" on this score, which averages ipSAE from ESMFold2 fast, ESMFold2 full and Protenix. They should never be ranked against antibodies on it, because the screen missed three of the five antibody-derived PD-L1 binders tested and three of the four marketed ones.